A homeowner using a renovation estimator asks for a kitchen quote, then adds, "Price the two bathrooms as well." The Java backend started Claude Opus 5.6 with a token allowance sized for one room, and the developer assumes the job must be restarted.

It can continue. A task budget (beta, Messages API, header `task-budgets-2026-03-13`) is an advisory token total for an agentic loop, and it can change partway through a task. The next request carries a new value in the top-level output configuration:

```json
{
  "output_config": {
    "task_budget": {"type": "tokens", "total": 150000}
  }
}
```

Java and PHP name these `taskBudget` in `outputConfig`, while C# and Go use `TaskBudget` in `OutputConfig`.

The change has a cost for prompt caching, which reuses prompt prefixes across requests. The budget is part of the rendered prompt, so the new value doesn't match cache entries created under the old one.